**If I disable the built-in browser for our Claude org, what breaks? We have developers on Claude Code and a sales team using the Chrome extension.**

Turning off **Built-in browser** on a Claude Team or Enterprise plan closes it to everyone: users can't open it, and Claude can't open it either. Your sales team is unaffected, because this setting doesn't change Claude in Chrome.

Your developers will see a difference. On the latest Claude desktop app, the browser in Claude Code is then limited to opening local development servers, so it won't open other sites. An Owner or Primary Owner makes the change in **Organization settings > Capabilities**.